Filtering tool lists according to what each client supports, and maintaining separate SDK invocation patterns for sync and async tools, were burdens that the authors of the Model Context Protocol (MCP) tasks design wanted to avoid. Both came with an approach that made asynchronous execution specific to tools, which also called for more involved capability negotiation and version handling. That approach was proposal #1391. SEP-1686 (Tasks), created 2025-10-20 and now a historical record, cites these costs as one reason it adopted the general task primitive.